# Test plan: resuming turns on a message thread

These cases exercise an integration that combines message threads with Resumable Messages (beta) on the Claude API, using `claude-opus-5-6`. A message thread stores a conversation's complete blocks on the server; a resumption token continues a turn that paused.

**Case 1: headers.** Capture all requests of one thread. Each of them, resuming or not, must carry both `message-threads-2026-08-12` and `resumption-2026-10-08`.

**Case 2: shape of the continue request.** After a pause, compare the outgoing body with this one:

```json
{
  "model": "claude-opus-5-6",
  "max_tokens": 32768,
  "messages": [],
  "thread": { "type": "continue", "previous_message_id": "msg_01XFDUDYJgAACzvnptvVoYEL" },
  "resumption": { "type": "enabled", "token": "Er0BCkYIBxgC..." }
}
```

Assert that `messages` is an empty array, that the token is present, and that neither `system` nor `tools` appears.

**Case 3: two pauses in one turn.** The second continue request has to start from the most recent paused response, not the first.

**Case 4: missing token.** Simulate an early stop without a token. A thread response isn't guaranteed to get one, so the code must not assume that it exists.

**Case 5: newer response during error handling.** Make the continue request fail with an `error_code` that starts with `thread_`, then deliver a newer response that paused. The code should process it as the next response of the turn and use its token for all later resuming.

**Case 6: the SDK's thread helper.** Resume once by creating a new tool runner on the thread and once by sending a request with no messages. Both routes should work with no token in application code, because the helper sends it.